**Worked example: filling in one finding block**

In Step 3 of the vendor-agreement-review skill, part of Anthropic's commercial-legal plugin in anthropics/claude-for-legal, Claude compares every category of the team's playbook (its recorded negotiating positions) with the corresponding contract section. Each deviation is written up in this template:

```markdown
### [Section X.X]: [Issue name]

**Playbook says:** [our standard position, quoted from `~/.claude/plugins/config/claude-for-legal/commercial-legal/CLAUDE.md`]

**Contract says:**
> "[exact quote from the contract]"

**Gap:** [Missing term | Weaker than standard | Weaker than fallback | Non-standard structure | Unacceptable]

**Legal risk:** 🔴 Critical | 🟠 High | 🟡 Medium | 🟢 Low
**Business friction:** 🔴 Blocks deals | 🟠 Slows deals | 🟡 Confuses customers | 🟢 Invisible

**Why it matters:** [one or two sentences in plain English — what goes wrong
for the business if this term stays as-is]

**Proposed redline:**
> "[the specific replacement language — ready to paste into a markup]"

**If they won't move:** [the fallback from `~/.claude/plugins/config/claude-for-legal/commercial-legal/CLAUDE.md`, or "escalate to [person]"
if no fallback exists]
```

Suppose a vendor's clause falls short of the team's standard position but stays within the fallback range.

1. The first two fields hold quotations: the playbook position and the vendor's exact words.
2. One of the five gap types is chosen. "Weaker than standard" describes this clause.
3. Legal risk follows the skill's calibration. A term inside the fallback range but below standard is 🟡 Medium, which means raising it in the first round and accepting it if it is the last item left open.
4. Business friction is rated on its own scale, from Blocks deals down to Invisible.
5. The business consequence is stated in a sentence or two, followed by replacement language ready for a markup.
6. The last field gives the playbook's fallback. A category with no fallback would name a person to escalate to.

Had the playbook explicitly tolerated the clause, or had the difference been purely stylistic, the rating would be 🟢 Low: it is noted, and no negotiating capital is spent on it.